A freelance marketer who looks after three local trade businesses wants to see one month of AI-assisted social posting from start to finish before trying it for a client. Anthropic's small-business plugin, in the GitHub repository anthropics/knowledge-work-plugins, has such a walkthrough. Its social-content-engine skill includes a worked example at `small-business/skills/social-content-engine/reference/examples/okonkwo-campaign.md`.

The example follows a sample business, Okonkwo Mechanical, an HVAC company with four techs run by Ray Okonkwo. It opens with Ray asking, "We've gone quiet on Facebook. Can you get us posting again?" The July run then moves through a content calendar, design generation in Canva, and captions and an email written in Ray's own voice. Reading it shows the marketer where Claude stops to ask the owner for a decision, such as the posting cadence and the generation budget.